**What actually is a "custom skill" for Claude? Is it a plugin I have to code?**

You don't need to write code to make one. A custom skill is a folder that holds a `SKILL.md` file, and that file contains instructions for Claude. If the job calls for it, you can also put scripts and reference files in the folder, but those are optional extras. Claude doesn't carry the skill into every conversation. It loads the skill when the task in front of it matches the description you gave the skill. The format isn't a private convention either: custom skills follow the Agent Skills specification, published at agentskills.io/specification, and that specification is the place to look when you want more depth than the basics.